**Canopy build plan: final integration test**

The `<final_integration_test>` block of the Canopy build plan (`prompts/canopy/BUILD_PLAN.md` in Anthropic's archived `riv2025-long-horizon-coding-agent-demo` repository) holds numbered, step-by-step scenarios for the JIRA-like app that use sample projects. Scenario 1, "First-Time User: Create Project and First Issue", creates "My First Project" with key "MFP", then adds an issue by clicking "Create issue" or pressing C. Scenario 2, "Sprint Planning Workflow", uses the project "Sprint Test" with key "SPR". It drags issues from the backlog into "Sprint 1", starts the sprint, moves issues on the board and completes the sprint.